Keeping track of which Zoom recordings have been copied to S3 requires a database entry per meeting. In the Zoom plugin's Recording Download Pipeline example, that entry stores the meeting's identifier in `meeting_uuid` and the storage location in `s3_path`. Two further fields record the time of archiving and whether the Zoom copy is gone:

```javascript
archived_at: new Date(),
deleted_from_zoom: false
```

The record is written with `db.recordings.upsert`, and the function that makes this call is `markAsArchived(meetingUuid, s3Path)`.